To permanently end the Claude API access of an iOS or macOS app that uses App Attest, first locate its app integration at `platform.claude.com/keys/app-integrations` in the Claude Console. Integrations from all of the organization's workspaces appear together, so read the **Workspace** column or pick a workspace in the **Workspace** filter. The three-dot **More actions** menu sits at the end of the matching row. The command to choose there is **Revoke**, followed by a confirmation.